The floor view in Claude for Manufacturing's daily-production-report skill draws machines from a layout that the user has confirmed. An asset added after that confirmation is not placed on the schematic. It is listed instead under *Not on the floor plan* with the note "new since the layout was confirmed". The purpose is to keep a stale layout from silently hiding a machine that was added recently.